The `VectorDB` class in the Claude Cookbook's Contextual Retrieval guide (September 2024) is a simple in-memory vector database, written in Python, that persists its data with pickle serialization. The guide chose this design because the code is easy to understand and requires no external dependencies. For production use, the guide advises considering hosted vector database solutions. `VectorDB` follows the same interface patterns as production solutions, which makes replacing it later easy.